A shared screen in the Zoom Video SDK can be received through a canvas from `getShareCanvas()` or as raw data from `getSharePipe()`, whose pipe takes `subscribe(resolution, delegate)`. Details about the share come from `getShareStatus()`, `getShareType()`, `getShareSourceId()`, `isAnnotationPrivilegeEnabled()` and `getShareSourceContentSize()`, which returns a `ZoomVideoSDKViewSize`. On Windows and Mac, `getRemoteControlHelper()` is also available. The Windows guide of the Zoom plugin in Anthropic's knowledge-work-plugins repository attributes every one of these methods to `IZoomVideoSDKShareAction`.